**Q: New to Go, so bear with me. I can see a key in the Claude API's response that has no matching field on my `message` value from the Anthropic Go SDK. Where did it end up, and what type am I dealing with?**

Look in `message.JSON.ExtraFields`. It is a `map[string]respjson.Field`, which means you index it with the property's name and receive a `respjson.Field`. Calling `Raw()` on that value returns the property's raw JSON as a string. Assuming `message` came from `client.Messages.New()` and the key is named `my_field`:

```go
raw := message.JSON.ExtraFields["my_field"].Raw()
fmt.Println(raw)
```

This map is for properties the response struct doesn't define. A property the struct does define has its own entry under `JSON`, such as `message.JSON.ID.Raw()`.